An arguable claim, backed by citing the text, is what separates analysis from summary in a middle-school ELA task, and the task has to demand that kind of claim. Two more rules apply to the same grade band: where possible, a literary text is matched with an informational source, and by eighth grade an argument contains a counterclaim. Together these are the grades 6–8 non-negotiables in Anthropic's `k12-lesson-plan-creation` skill, one of the agent skills included with Claude for Teachers.